# How to cap one Claude Enterprise member at $500 a month

This procedure uses Set Spend Limit, a method in the Claude API's beta organization API. It applies to Claude Enterprise organizations, which use the method only for `user` limits, meaning caps on an individual member's metered spend. Seat-tier, group and organization-level defaults for Claude Enterprise are configured in claude.ai instead.

**1. Convert the amount.** The `amount` parameter is a non-negative integer written as a decimal string, expressed in the minor unit of the organization's billing currency. For USD the minor unit is the cent, so $500.00 becomes `"50000"`.

**2. Send the request** with the member's tagged ID in `user_id`:

```bash
curl https://api.anthropic.com/v1/organizations/spend_limits \
    -H 'Content-Type: application/json' \
    -H 'anthropic-version: 2026-10-21' \
    -H "Authorization: Bearer $ANTHROPIC_API_KEY" \
    -d '{
          "amount": "50000",
          "scope": {
            "type": "user",
            "user_id": "user_01WxYzAbCdEfGhJkMnPqRsTu"
          },
          "period": "monthly"
        }'
```

The method has two optional headers of its own: `anthropic-version`, a string, and `anthropic-beta`, an array of AnthropicBeta values. This command sends the first and omits the second.

**3. Read the response.** A successful call returns HTTP 200 with a `BetaSpendLimit` object whose `type` is `"spend_limit"`. Compare `amount`, `currency` (for example `"USD"`), `period` and `scope` with what you intended. An example 200 response also holds `id`, `is_enabled`, `created_at` and `updated_at`, along with an `auto_raise` object. That nested object contains `expires_at`, `spend_limit_increase_request_id` and `reverts_to`, and `reverts_to` in turn has an `amount` and `"type": "amount"`.